**Q: What is Rowan? I saw it mentioned alongside Rocket Money and I'm not sure if it's a separate app.**

Rowan is Rocket Money's financial agent, built on Claude, and people reach it by text message. A user sends a question in plain language and Rowan does the work. Rocket Money itself is a personal finance app that millions of people use to track spending, cancel subscriptions, negotiate bills, and automate savings. Claude's case study of the company describes Rowan as Rocket Money's newest innovation, so it belongs to Rocket Money's offering and is used through a text conversation.